**Q: I've been an Admin on Claude Console for a long while and thought any Admin could delete an org from settings. Mine shows a message about contacting the Support team instead. Is there a way around it?**

There isn't a self-service route for that organization. Console Admins can delete a Claude Console organization themselves from the Organization page (platform.claude.com/settings/organization), but in some scenarios the deletion has to go through Anthropic's Support team. Claude Console tells you when that applies: a message about contacting Support appears when you try to delete the organization. Seeing it means that your organization can't be deleted via the self-service pathway, even with the Admin role. Contact the Support team to have it deleted, and prepare as for any deletion by notifying all users and backing up necessary data.